# Code review: a PyJWT verifier for Claude Code session tokens

A teammate wrote a Python service that accepts the `CLAUDE_CODE_SESSION_ACCESS_TOKEN` JWT from sessions in a Claude Code self-hosted environment (public beta, Team and Enterprise plans). The draft passed `audience="anthropic-api"` to `jwt.decode` and looked users up by `payload["account_email"]`. Both choices are wrong.

**Comment 1: wrong audience.** Every session token lists `anthropic-api` in its `aud` array of strings. For a self-hosted environment the array additionally contains the `ccpool_...` environment ID, the same value as `ccr:pool_id`. Only that ID rejects tokens issued to other organizations' environments.

**Comment 2: email is optional.** Anthropic records `act.email` and `account_email` at session creation only when the creating request's credentials carry an email. A session dispatched from the CLI can have neither, even though a user created it. Key on `act.sub` or `ccr:account_id`.

**Comment 3: a comparable key exists.** `ccr:account_id` is the creating user's tagged `user_...` account ID, which is `act.sub` minus its `user:` prefix. It compares as an equal string with `CLAUDE_RUNNER_ACCOUNT_ID` in the spawn-runner hook and with the value `--lock-to-account` accepts. Sessions created by the organization's service identity omit it, hence `.get`.

The corrected version:

```python
import jwt
from jwt import PyJWKClient

PREFIX = "sk-ant-cc-"
EXPECTED_POOL_ID = "ccpool_..."
jwks = PyJWKClient("https://api.anthropic.com/v1/code/.well-known/jwks.json")


def verify_session_token(raw: str) -> dict:
    if not raw.startswith(PREFIX):
        raise ValueError("not a self-hosted runner session token")
    token = raw.removeprefix(PREFIX)

    signing_key = jwks.get_signing_key_from_jwt(token)
    payload = jwt.decode(
        token,
        signing_key.key,
        algorithms=["ES256", "ES384", "ES512"],
        issuer="ccr",
        audience=EXPECTED_POOL_ID,
    )
    if payload.get("ccr:role") != "session_worker":
        raise ValueError("token is not a session_worker token")

    act = payload.get("act") or {}
    return {
        "creator_sub": act.get("sub"),
        "account_id": payload.get("ccr:account_id"),
    }
```

One deployment condition applies: by default, tokens for sessions behind a self-hosted Agent Proxy work only through the proxy and can't be verified by this service unless the runner is registered directly.